The tenant ID is right, the object ID is right, and the audience matches the decoded token. Even so, a wine shop's tasting-note writer on an Azure VM Scale Set gets nothing from the Claude API token exchange except a `401` `authentication_error` reading `Authentication failed`. The message gives no hint of the cause.

In this setup the federation issuer, which registers the shop's Microsoft Entra tenant with Anthropic for Workload Identity Federation, was left at its default maximum JWT lifetime of 1 hour. Azure managed identity tokens carry up to 24 hours between `iat` and `exp`, so that default rejects them and the exchange fails with the opaque error.

The fix is to set the issuer's `max_jwt_lifetime_seconds` to `86400`, either on the **Issuers** tab of the Workload identity page in the Claude Console or through the Admin API. The price is that a leaked Entra token remains exchangeable for longer; disabling the federation rule is the response to a leak.